Users of Ingrid's internal assistant complain about slow replies. The web front end runs on one machine and the agent on another, and she can't line up the two sets of logs well enough to see where the time goes for a given request.

The agent is built with the Claude Agent SDK for TypeScript, and version 0.3.216 added two fields meant for this: `user_message_uuid` and `request_sent_wall_ms`. Both sit on the success result message, and their purpose is cross-host request-latency correlation, meaning matching one request's timing across different machines. Ingrid can write both values into the agent's log whenever a success result arrives and use them when she joins those records to the front end's. Both fields are optional, so her logging code needs to cope when either one is missing.